Context Editing and Tool Search sit in different categories on Claude Platform, the first among the advanced features and the second among the tools, yet both bear on caching. Context Editing, which clears content from the context, affects the prompt cache. Tool Search interacts with the cache as well. An application that relies on caching should consider these effects before enabling either one.